**Quick check on Claude Tag: `bundle_limit_exceeded` is about how many Bundles our whole organization has, not about what's inside one Bundle, right?**

Right. The beta Claude Tag organization API returns `bundle_limit_exceeded`, with HTTP status 400, when the organization has reached the limit on Bundles. Its details object is `BetaBundleLimitExceededErrorDetails`, which holds only `error_code: "bundle_limit_exceeded"`. Limits on a Bundle's contents have their own codes. `domain_limit_exceeded` means the Bundle holds as many Bundle Domains as it can, and `repository_limit_exceeded` means an update adds an entry and the request or the Bundle would hold more than the limit.